**Mixed fleet of Windows, Mac and Linux. Can each run a different status line program in Claude Desktop?**

Use `platformOverrides` inside `sessionStatusLine` in Claude Desktop on 3P. Give a `command` under `win32`, `darwin` or `linux`. Systems you leave out run the setting's own `command`, which you must set even if all three have one.

```json
{
  "sessionStatusLine": {
    "command": "/usr/local/bin/statusline",
    "platformOverrides": {
      "win32": { "command": "C:\\Program Files\\Example\\statusline.exe" }
    }
  }
}
```

A `win32` path starts with a drive letter, while a `darwin` or `linux` path has no drive letter and no backslash. A wrongly formed path, or an unknown name such as `windows`, turns the status line off on every operating system. Older app versions reject the whole setting when `platformOverrides` is present, so update all devices first.